A release engineer keeps deployment credentials in a bucket with a bland name, and the files inside look like ordinary config. She doesn't want Claude Code's auto mode classifier, which reviews tool calls in place of routine prompts, to depend on recognizing them by their contents.

The Sensitive data locations & audiences entry of `autoMode.environment` fits this case. It lists the buckets, databases, or paths that hold personal data, confidential business data, credentials, regulated data, or similarly sensitive material. It also states the audiences that the data in each location may be shared with. The classifier then protects those locations instead of guessing from content. She writes both parts in plain prose:

```json
{
  "autoMode": {
    "environment": [
      "$defaults",
      "Sensitive data locations & audiences: s3://acme-misc-config holds deployment credentials, shared only with the release team"
    ]
  }
}
```